Stops with no token are a defined case in Resumable Messages, the Claude API beta (header `resumption-2026-10-08`) for resuming paused turns. A response can end with `stop_reason` equal to `max_tokens`, `server_timeout` or `pause_turn` while `stop_details.resumption` has a type other than `available`, for example `unavailable`. A resumable response shows this shape instead:

```json
{"type": "available", "token": "..."}
```

Because new types can be added during the beta, the reliable test is whether the type equals `available`, not whether it equals `unavailable`.